# How to build a model dropdown that avoids Claude API 404s

A settings screen with a free-text model field invites 404 Not Found errors from the Claude API. These steps replace it with a list.

**Step 1: ask the API what is available.** One call reports which models your organization can use:

```
GET /v1/models
```

Fill the dropdown from the result.

**Step 2: stop accepting hand-typed version numbers.** A person who types the version with a dot produces `claude-sonnet-4.6`, and the request fails with a 404. The ID uses hyphens throughout: `claude-sonnet-4-6`.

**Step 3: pick a valid default.** Either an exact ID copied from the models documentation or an alias works. `claude-opus-5-6` is an example of an alias that the API accepts.

**Step 4: recheck saved choices.** A selection stored long ago may name a model that has been retired, and a retired ID returns 404. Compare the saved value with the current list when the screen loads.

**Step 5: word the error carefully.** When a `not_found_error` message begins with `model: <id>`, two explanations remain open: the ID does not exist, or it exists and your organization cannot use it. The responses are identical, because the API does not reveal a model's existence to callers without access. Text such as "This model is unknown or unavailable to your organization" covers both.

**Step 6: keep the URL in view.** A request to an invalid endpoint is also a 404, so a changed path can be the culprit even when the model selection is right.